**503 `storage_not_ready`: broken bucket permissions?**

That code belongs to the normal wait and can appear even when setup succeeded. On Claude Platform, pointing a workspace at a customer-owned bucket under Enterprise Frontier Safeguards (EFS, in beta) doesn't take effect immediately. While the switch is in progress, Messages API requests to that workspace can return a 503 error with the code `storage_not_ready`. Try the request again in a minute.

For a workspace that had no bucket, the switch usually takes effect within 10 minutes, though it can run longer. To see whether it has happened, look for new objects under `slab/` or `safeguards-data/slab/` in your bucket. If none have appeared 4 hours after the change, contact your Anthropic account team.